**Keeping an idle background session alive**

A Claude Code background session could be kept running through idle periods as of version 2.1.147, released May 21, 2026. Such a session picked up Claude Code updates through an in-place restart, and when memory was under pressure, non-pinned sessions were shed first, though it could still be shed afterward. The mechanism was pinning, done by pressing `Ctrl+T` in `claude agents`.